**Joining the widget election when `toolresult` is slow**

Claude mounts a separate iframe each time it calls a tool that renders an MCP App, and the copies can elect the newest one over a shared `BroadcastChannel`. A copy that announces only from inside its `toolresult` listener stays silent until the host delivers that event, which carries the server-minted election key. Developers who want the copy to take part anyway replace the listener so that it only resolves a promise holding the key. After `connect()`, they race that promise against a short timer. This technique is the delayed-key fallback.